**`memory_sync_interval`, `memorySyncIntervalMs`, `MemorySyncInterval`**

These three names are the same `EnvironmentWorker` option in Claude Managed Agents (beta) self-hosted sandboxes: the interval between memory-store syncs. Units differ by SDK. Python's `memory_sync_interval` is in seconds, TypeScript's `memorySyncIntervalMs` is in milliseconds, and Go's `MemorySyncInterval` is a duration. The default is 15 s and the minimum is 5 s. Lowering the value shrinks the period during which memory can be stale, and it raises the number of memory-store requests.